Metrics-review, the skill in Anthropic's Product Management plugin, goes beyond single metrics and has Claude look for correlations. It names three checks: whether changes in one metric correlate with changes in another, whether there are leading indicators that predict changes in lagging metrics, and whether segment breakdowns reveal that an aggregate trend is being driven by a specific cohort.